A video-editing startup runs the self-hosted Claude Managed Agents quickstart stack on one machine and wants the agent's commands to execute on a second, larger one. The developer preparing `cma-server-admin bootstrap`, the admin CLI command that creates an environment and its key, is unsure which address to give it.

The `-base-url` flag takes the address where the workers reach the server, so their location decides it:

* Workers on the machine that runs the quickstart stack use `http://127.0.0.1:8400`.
* Workers on another machine use the `https` address of the TLS proxy placed in front of the server.

His workers are remote, so he passes the proxy's `https` address. The admin CLI calls the server at that same address, which means he has to run the command on a machine that can reach it.